Adversarial review is required on every fix in the survey build step of Anthropic's Claude Code Migration Kit. The prompt `prompts/05-survey-build.md` applies the same contract as Step 3: separate contexts, and every finding cites a rule or a source line. The prompt acknowledges the price, noting that review doubles the cost of each module slice of errors. It also points to Run 1 in the kit's RUN-NOTES, which skipped the per-file review pass entirely; the exact failure class that the review catches survived to the compiler.